Before writing any integration, Tomasz, a platform engineer at a university, wants one terminal command that proves he can pull daily figures on what staff create with Claude. The Get Artifact Activity endpoint of the Claude API returns those figures: artifact-creation counts for a single UTC day, split by artifact MIME type and by whether the artifacts were shared.

The complete curl call is:

```bash
curl -G https://api.anthropic.com/v1/organizations/analytics/artifacts \
    -H 'anthropic-version: 2026-10-21' \
    -H "Authorization: Bearer $ANTHROPIC_API_KEY" \
    -d 'date=2026-09-01'
```

It has four parts: the URL with `-G`, the version header, the bearer token read from the `ANTHROPIC_API_KEY` environment variable, and the date. Tomasz exports a key that carries the `read:analytics` scope and swaps in the day he cares about. That day must be 2026-01-01 or later, and data typically lags by one day.